**Q: My MCP client hit a server where one tool has a broken `x-mcp-header` value. Should I fail the whole tool listing, or ignore the bad annotation and keep the tool?**

Neither. `x-mcp-header` marks a tool parameter to be mirrored into an HTTP header, and the Model Context Protocol proposal SEP-2243 (created 2026-02-04, status Final) constrains its values. A client using the Streamable HTTP transport MUST reject a tool definition in which any such value violates those constraints. Rejecting means excluding that one tool from the result of `tools/list`.

The purpose is isolation: a single malformed definition doesn't prevent the server's other valid tools from being used. Clients on other transports, such as stdio, MAY ignore the annotations entirely. SEP-2243 records the accepted design, so verify against the current MCP specification.